**Turning off automatic retries in `@anthropic-ai/sdk`**

*Our job queue already re-runs failed work, so I'd like the Anthropic TypeScript SDK to try once and give up. One call should be more persistent, though. Can I have both?*

You can, with `maxRetries`. It controls how many times the SDK retries, and it defaults to 2. Setting it to 0 in the client constructor disables retries for all requests. For the persistent call, pass a different value in the second argument, after the request parameters:

```typescript
import Anthropic from "@anthropic-ai/sdk";

const client = new Anthropic({ maxRetries: 0 });

await client.messages.create(
  {
    max_tokens: 1024,
    messages: [{ role: "user", content: "Hello, Claude" }],
    model: "claude-opus-5-6"
  },
  { maxRetries: 5 }
);
```